Halfway through connecting her lab's analysis repository to Claude, Yuki, a bioinformatics researcher, sees her browser open a GitHub page while the terminal sits waiting. She is unsure whether something broke or whether the next move is hers.

The move is hers. During `/install-github-app`, the Claude Code command for quick setup of the Claude Code GitHub Action, the Claude GitHub App page at github.com/apps/claude opens in the browser. Yuki installs the app there and gives it access to the repository she is connecting. Installing the Claude GitHub App grants it several permissions, and the full set is listed under GitHub App permissions in the Claude Code documentation. When the installation is finished, she goes back to Claude Code and presses Enter so that setup can continue.